**With "Always start with the default model and effort level" on, are users stuck on that model? Which Claude products does it cover?**

Users aren't stuck. With this Claude Enterprise setting on, they can still change the model and effort level within a conversation, and their next conversation starts on the default again. When the default changes, for instance by moving to a newer version of your chosen model, everyone's next conversation starts on the new one.

It applies in chat, Cowork, Claude Code, Claude for Office, Claude Design, and Claude Science. Members who have Auto through the model router (beta) are an exception: on web and desktop, their new chats in the unified Claude experience start on Auto, even if they switched models in their last chat.